**`anthropic-storage-<organization ID>` and `anthropic-storage-<RoleDigest>`**

`anthropic-storage-<organization ID>` names the CloudFormation stack of a customer-owned Amazon S3 bucket set up with fixed role names, and `anthropic-storage-<RoleDigest>` names it otherwise. Your deploy command shows the name. In Enterprise Frontier Safeguards (EFS, in beta), deleting this stack removes Anthropic's access while the bucket and its key survive. Redeploying the template won't bring that access back, so contact your Anthropic account team before you select the bucket for a workspace again.